**Q: What should our error logger capture from failed Claude Tag API responses so that a support ticket is useful later?**

Capture the `request_id` from the response body, because that is the value to include when you contact support about a failed request. Having the logger save it at failure time means it's on hand when someone writes the ticket.

For your own debugging, also record the HTTP status and `error.details.error_code`. Where one status has several causes, the response can hold that code, and it identifies the cause; without a code, go by the status. Errors from the Claude Tag API, which is in beta for Claude Enterprise organizations only, follow the standard Claude API error shape.